**Q: Why does Claude for Manufacturing keep a separate Quality Register? Couldn't each nonconformance write-up just stand on its own?**

One run only knows about one NCR (nonconformance write-up). A list of open corrective actions needs all the other NCRs as well, and the Quality Register exists to supply that list. Claude for Manufacturing, a reference implementation plugin in the anthropics/claude-plugins-official repository, treats the register as a live dashboard, meaning a page that is published once and then updated in place. Each NCR or 8D run writes its own row into the `ncrs` collection and then rebuilds the whole page from every row stored there. The skills that publish it are `ncr-writeup` and `root-cause-capa`, and also `inspection-to-capa`, which runs those two.